**I'm a researcher and new to Claude. Which product should I look at for reviewing papers and analyzing my experimental data?**

Look at Claude Science. It runs literature reviews, data analyses, and computational workflows in Claude, and it is the product meant for people who need to analyze literature and data. Both halves of your request are covered. Reviewing the papers in your field is a literature review, and working through your experimental results is a data analysis. If your research also involves computational workflows, those are the third kind of work that Claude Science runs, so you can start from the same product for all three.